Helen manages a small veterinary clinic. Her offer letter for a receptionist is ready, and she wants to know what will happen in her browser first and whether she needs to do anything.

In Anthropic's Small Business plugin, the job-post-builder skill lays out the opening of its DocuSign browser flow, which uses Claude in Chrome. Claude navigates to `https://app.docusign.com`, where the user should already be logged in. If a login screen appears, Claude is told to pause, ask Helen to log in, and then continue.

Next come two clicks: **Start**, then **Send an Envelope**. Depending on the UI version, the label may be **New** or **Use a Template**. Claude then clicks "Upload Documents" and uploads the `[Role]-Offer-Letter.docx` file created in Phase 5. The flow applies only when the user chose DocuSign in Phase 1, and it ends with a draft.